**Finding out which agents run in Claude Enterprise**

"How many AI agents do we actually have, and what are they connected to?" An IT administrator at an architecture firm gets this question from her director. Her only answer is a survey she sent to staff, and half of them never replied.

WithWings can answer it from real activity. This third-party platform uses the Claude Compliance API to discover the AI agents and sessions across a Claude Enterprise environment. It then maps their identities, their permissions, and their integrations.

Setup has two steps. The organization's Primary Owner enables the Compliance API in Organization settings > API, which no other role can do, and an access key is created there with "+Create key". The Primary Owner can make a key covering every linked organization, while an Owner's key is limited to their own. She then connects using the WithWings setup guide.